**I'm new to fund operations and have been asked to set up the data room for an offering in Juniper Square. Can Claude help with that?**

Yes, through the `data-room-builder` skill in the Juniper Square plugin for Claude. According to the plugin's marketplace listing, the skill builds an offering data room in Juniper Square, or adds to one that already exists, working from the files of the GP (general partner) itself. The listing describes three pieces of work. The skill reads the PPM (private placement memorandum) or the teaser to get the deal terms. It lays out the folders. It also uploads each file with NDA, watermark and download settings.